**Tracing each value in a search-derived trial record**

Each filled field of a trial record assembled from web search can be traced to the URL(s) stating it, because the record lists them under `"field_sources"`. The label `"source": "web search (not the registry)"` shows that the record came from search results, and `"fetched_at"` is written as it is for any other record. The overall layout remains the `trial_record` shape. Anthropic's Clinical Trial Forecast skill, in the anthropics/life-sciences repository, prescribes this format for runs that have web search but neither a registry connector nor web fetch.